**If I start a cloud session from Claude Desktop and then close the app, does the work stop? And do I get a separate compute bill?**

No on both counts. A cloud session in the Code tab, which runs on Anthropic-managed infrastructure by default, carries on in the background after you close the app.

There are no separate compute charges for cloud sessions. They do draw on your plan, though: the usage counts toward your subscription plan limits.